**Zoom Meeting SDK and Video SDK: where they come from**

The Zoom Meeting SDK and Video SDK must be downloaded from the Zoom App Marketplace after signing in. The Marketplace reference in the Zoom plugin, a partner-built Claude plugin in Anthropic's `knowledge-work-plugins` repository, marks this warning as important and states: "They are not available on public package managers (except Web SDKs via npm)." The Web SDKs are therefore the one case that can be obtained through npm.